**Can I skip the wait when a Claude Code goal is counting down to a retry? And can I disable those retries altogether?**

Yes to both. In interactive sessions on Claude Code v2.1.269 or later, a `/goal` that hits a failure you don't have to fix stays set, and Claude Code either retries or pauses. Whether it is waiting to retry or paused, sending a message starts the next turn immediately.

To turn automatic retries off, set `CLAUDE_CODE_GOAL_CHECKIN_MINUTES` to `0`. That value has a second effect: it disables check-ins too. Check-ins are the prompts in which Claude Code, after background work has kept a goal waiting, lists the running tasks and asks Claude to read their output and fix or stop any that are stuck.